Agentic coding tools, according to Anthropic's Code Modernization Playbook, embed powerful coding models directly into development workflows. They provide deep codebase awareness, and they can securely edit files and run commands inside existing development environments. The playbook says that recent advances in these tools let development teams take on modernization projects that had previously been deemed "too complex, risky, or resource-intensive."